**Decision guide: two ways to stream with the Anthropic TypeScript SDK**

Streaming delivers a Claude API response as a series of events, and the Anthropic TypeScript SDK carries them over Server-Sent Events (SSE). There are two entry points, and the choice turns on whether you want the SDK to assemble the finished message.

**Choose `client.messages.create` with `stream: true` when memory matters or you want raw events.** The call returns an async iterable of stream events and nothing more. It does not build a final message object for you, which is why it uses less memory.

```typescript
const client = new Anthropic();

const stream = await client.messages.create({
  max_tokens: 1024,
  messages: [{ role: "user", content: "Hello, Claude" }],
  model: "claude-opus-5-6",
  stream: true
});
for await (const messageStreamEvent of stream) {
  console.log(messageStreamEvent.type);
}
```

To stop this stream early, `break` from the loop or call `stream.controller.abort()`.

**Choose `client.messages.stream` when you want event handlers and the complete message.** This helper adds accumulation, meaning that it gathers the events into a whole message. A handler registered with `.on("text", ...)` receives text as it arrives, and `finalMessage()` resolves to the full result.

```typescript
const helperStream = client.messages
  .stream({
    model: "claude-opus-5-6",
    max_tokens: 1024,
    messages: [{ role: "user", content: "Say hello there!" }]
  })
  .on("text", (text) => {
    console.log(text);
  });

const message = await helperStream.finalMessage();
```

A program that shows text live and then stores the finished reply fits the helper. A program that handles each event once and never needs the assembled message fits `stream: true`.